**Worked example: a Zoom Cobrowse SDK session with a custom PIN, drawing and scrolling**

Suppose a developer wants a cobrowse session, in which a support agent views a customer's browser, to use the code `MYPIN123`, to let both people draw, and to let the agent scroll after the customer approves. The steps follow the get-started guide in the Zoom plugin (anthropics/knowledge-work-plugins).

First come the init settings. The two annotation flags give drawing tools to the agent and the customer. The `remoteAssist` block turns on scrolling by the agent, and `enableCustomerConsent: true` makes customer approval mandatory.

```javascript
const settings = {
  allowAgentAnnotation: true,
  allowCustomerAnnotation: true,
  remoteAssist: {
    enable: true,
    enableCustomerConsent: true,
    remoteAssistTypes: ['scroll_page']
  }
};
```

Next is the PIN. Bring Your Own PIN (BYOP) replaces Zoom's auto-generated code with one the app generates, 1-10 characters of letters and numbers. `MYPIN123` has eight characters, so it fits. The developer adds `"enable_byop": 1` to the JSON Web Token (JWT) payload and supplies the code at session start:

```javascript
session.start({
  customPinCode: 'MYPIN123',
  sdkToken: token
});
```

Testing uses two browsers, or incognito plus normal mode. The developer starts the session on the customer page. In the guide's default test, this is where the 6-digit PIN is noted and then entered in the agent page's iframe; with BYOP, the agent enters the custom PIN. The agent should see the customer's browser, with "Connected" on both sides. After drawing and scrolling are tried, either side can click "End Session".